**A 5xx response to a scope-change code exchange (Claude Platform Linked billing, beta)**

A code exchange for a change of scopes, such as adding `offline_access` to `billing:attribution`, ends the customer's earlier connection and makes a new one. If that exchange fails with a 5xx response, the earlier connection between your user profile and the customer's Claude organization might have ended already. Claude API requests that you bill to the customer are refused until a new exchange succeeds.